To get another attempt after a failed Zoom cloud recording download, the Zoom plugin's Recording Download Pipeline code rethrows the caught error so that `async-retry` runs the download again:

```javascript
throw error;  // Retry
```

Any error other than HTTP 404 reaches this line. An HTTP 401 response reaches it too, but only after one extra step: the code checks `error.response?.status === 401` and renews the access token before rethrowing. That renewal is done by `await refreshAccessToken()`.